# How to set materiality thresholds and rank investigations

These steps follow the `variance-analysis` skill from Anthropic's finance plugin (anthropics/knowledge-work-plugins). A materiality threshold is the line above which a variance needs investigation and a narrative explanation.

**Step 1: weigh four factors.** Start from financial statement materiality, which is typically 1-5% of a benchmark such as revenue, total assets or net income. Give larger line items lower percentage thresholds. Consider higher thresholds for volatile items, which may otherwise produce noise. Ask what size of variance would change a management decision.

**Step 2: fix the dollar threshold.** This figure depends on the organization's size. The skill cites 0.5%-1% of revenue as common practice for income statement items.

**Step 3: apply the recommended percentages.**

| Comparison | Percentage threshold |
|---|---|
| Actual vs Budget | 10% |
| Actual vs Prior Period | 15% |
| Actual vs Forecast | 5% |
| Sequential (MoM) | 20% |

**Step 4: flag variances.** Exceeding either test, dollar or percentage, is enough to trigger investigation.

**Step 5: order the work.** If several variances are flagged, take them in this sequence:

1. The largest absolute dollar variance, which has the biggest P&L impact.
2. The largest percentage variance, which may indicate a process issue or error.
3. A variance in an unexpected direction, opposite to trend or expectation.
4. A new variance on an item that was on track and is now off.
5. A cumulative or trending variance that grows each period.

The skill offers workflow assistance rather than financial advice, and it calls for review by qualified financial professionals before any analysis is used in reporting.